**Ops is writing the deployment config for our Java webhook receiver. I told them `ANTHROPIC_API_KEY` covers everything, including Managed Agents webhook verification. Right?**

Not quite. The webhook secret has its own variable: `ANTHROPIC_WEBHOOK_SIGNING_KEY`. A client created this way in the Anthropic Java SDK reads the signing secret from it:

```java
import com.anthropic.client.okhttp.AnthropicOkHttpClient;

var client = AnthropicOkHttpClient.fromEnv();
```

`client.beta().webhooks().unwrap(...)`, the beta method that checks the signature and timestamp of a Claude Managed Agents webhook and parses the event, then uses that secret. `ANTHROPIC_API_KEY` is one of the places `fromEnv()` looks for your API credentials, along with `ANTHROPIC_AUTH_TOKEN` and an `ant auth login` profile. Ask ops to set `ANTHROPIC_WEBHOOK_SIGNING_KEY` too.